**Two blank labels on the architecture diagram**

While drawing a system map for a robotics manufacturer's maintenance-manual assistant, a developer places every component on a location. The box for the Claude API has two empty labels: the place where the model does its processing, and the place where data is kept. She wonders whether her team has any say in either.

In a Claude Console organization, the kind used for building with the Claude API, the feature to look at is data residency. It sets two things: where inference runs, meaning where Claude processes a request, and where data is stored. Those match her two labels.

Data residency concerns location. How long Anthropic keeps data, including zero data retention, is covered separately under API and data retention.